**Test a Telemetry Destination on Google Cloud (Anthropic managed)**

On Google Cloud (Anthropic managed), the Claude API's Test a Telemetry Destination endpoint sits under `claude.googleapis.com`, after a prefix that names the project and ends in `locations/global/claudeOrganization/invoke`. The POST has an empty body, and its bearer token comes from `gcloud auth application-default print-access-token`. `$DESTINATION_ID` selects the destination that gets the test span.

```bash
curl https://claude.googleapis.com/v1/projects/$ANTHROPIC_GOOGLE_CLOUD_PROJECT/locations/global/claudeOrganization/invoke/v1/organizations/telemetry_destinations/$DESTINATION_ID/test \
    -X POST \
    -H 'Content-Length: 0' \
    -H 'anthropic-version: 2026-10-21' \
    -H "Authorization: Bearer $(gcloud auth application-default print-access-token)"
```